Ask one question before choosing a credential for a serverless function, an LLM gateway or a bearer-token-only tool that calls Claude Platform on AWS: does the calling process hold AWS credentials itself? If it does, it can sign with SigV4 (AWS Signature Version 4), which is usually the simpler route. If the credentials live in a separate process, skip provisioning a long-lived key in the AWS Console. Have the process with the credentials generate a time-limited token and hand it over. That token is called a short-term API key.